A reviewer in Fatima's group asks a fair question about a potency figure in her draft: where did it come from, and can it be trusted? She got the number through Claude and needs to trace it.

If the figure came from the ChEMBL connector in Claude, the trail exists. On the provider side, the connector queries ChEMBL's RESTful API and SQL database. That database holds standardized, manually curated data extracted from medicinal chemistry literature, clinical trials databases, and high-throughput screening campaigns. All of its bioactivity data includes confidence scores, data validity flags, and full provenance tracing back to the original publications. Fatima can ask Claude to show the confidence score, validity flag, and literature reference for the measurement, then check the cited publication herself.